A clinical operations lead is asked to brief her leadership on how drug studies might be run several years from now, and on what conditions AI should meet in that work. Evinova gave a forecast on Anthropic's Claude for Life Science Teams page that addresses both questions. It predicted that "The clinical trial of 2030 will be designed by AI, managed by intelligent agents, and continuously optimized in ways that are simply beyond human bandwidth at scale." Evinova said it is building toward that future now. On conditions, it said its partnership with Anthropic works because the two agree that AI in clinical development "must be safe, explainable, and accountable." In her briefing, the 2030 picture belongs under Evinova's name as a prediction about the future.